**Q: What exactly does the copied prompt look like in a document-critique playground, and what appears before I've decided anything?**

The `updatePrompt()` function builds it, in the document-critique template of the playground plugin (Anthropic's claude-plugins-official repository). With no approved suggestions and no comments, it shows a placeholder and returns. Otherwise the prompt opens with "Please update [DOCUMENT] with the following changes:". Under "## Approved Improvements", each approved item appears as its bold `lineRef` (line reference) plus the suggestion text. When a comment exists, "→ User note:" follows with the trimmed comment.

```javascript
let prompt = 'Please update [DOCUMENT] with the following changes:\n\n';

if (approved.length > 0) {
  prompt += '## Approved Improvements\n\n';
  for (const s of approved) {
    prompt += `**${s.lineRef}:** ${s.suggestion}`;
    if (s.userComment?.trim()) {
      prompt += `\n  → User note: ${s.userComment.trim()}`;
    }
    prompt += '\n\n';
  }
}
```